An IT administrator at a shipping firm wants her Claude Desktop traffic to leave through one dedicated HTTP proxy, separate from whatever proxy each laptop's operating system is set to use. Staff keep changing their system settings, and she is tired of chasing them.

Claude Desktop on 3P, the third-party deployment of the app, has a managed-configuration key for this: `egressProxyUrl`, shown in the app as Proxy server URL. It takes a string and has been available since version 1.44121.1. Once it is set, the app's traffic and the agent's traffic go through that HTTP proxy instead of following the operating system's proxy settings.

She should treat it as a route and nothing more, because it is not a network access control. An outage also has a clear effect: when the proxy is unreachable, requests fail, and the app does not fall back to a direct connection.